Pagination in the Claude Platform Admin API, the API for organization management, is specified in the Admin API reference. That page, `https://platform.claude.com/docs/en/api/admin.md`, likewise defines the parameters that the endpoints take and the responses that they return. It is separate from the Admin API guide, which covers authentication and SDK/CLI usage.